**Our identity provider rotated its signing keys, and now every Anthropic WIF exchange returns 401. What do I fix?**

Key problems are one cause of `401` `authentication_error` in Workload Identity Federation (WIF). Anthropic verifies your JWT against the issuer's JSON Web Key Set (JWKS). The exchange fails if fetching the JWKS fails, if the JWKS is stale, or if the JWT was signed with a key that the set doesn't contain.

The remedy follows the JWKS mode configured on your issuer:

- `inline`: update the issuer with the rotated keys yourself.
- `discovery` or `explicit_url`: confirm that the JWKS endpoint is reachable on port 443.

The response message is always `Authentication failed`, so use the Claude Console's authentication history to see which validation step failed.